**Q: A teammate's machine printed `Unknown --effort value 'ultracode'` at launch. The same command works for me. What's different, and what should it do?**

Your teammate's Claude Code is older than v2.1.203. Before that version, `--effort ultracode` printed that message and the session started at the default effort. On v2.1.203 or later, this works:

```bash
claude --effort ultracode
```

The flag does two things: it turns on ultracode, the setting under which Claude orchestrates dynamic workflows for substantive tasks, and it sets the effort level to `xhigh`. Passing `effortLevel: "ultracode"` through the Agent SDK, such as in an `applyFlagSettings()` request, has both effects and the same version requirement. Ultracode also needs workflows turned on and a model that supports `xhigh`.